Priya runs IT for a logistics company, and her dispatchers keep asking whether Claude can work inside the web tools they use all day. She wants to know whether that option exists for their version of the desktop app and when it arrived.

It does exist. Anthropic's Claude changelog announced on Sep 17, 2026 that a built-in browser was available in Claude Desktop on third-party (3P). That is the form of Claude Desktop that sends model inference through a provider the organization configures. According to the announcement, admins can turn the browser on for two kinds of session, Cowork and Code.

The decision belongs to Priya as admin, because the browser is off by default. She can set `builtinBrowserEnabled` to `true` in the managed configuration and restart Claude Desktop, or use the Enterprise Admin Console if she manages the app there.